The Kubernetes projected-token path is a second option for Amazon EKS workloads that authenticate to the Claude API with Workload Identity Federation (WIF). It stands in for the recommended approach, which calls the AWS STS `GetWebIdentityToken` API to obtain an AWS-signed identity token. Setting up the projected-token path takes fewer configuration steps, but it functions only inside a pod.